**`POST /v1/dreams/{dream_id}/archive` (Archive a Dream)**

`POST /v1/dreams/{dream_id}/archive` is the Archive a Dream endpoint in the Claude API's beta Dreams feature. It hides a dream from the default list of dreams and applies to dreams whose status is `completed`, `failed`, or `canceled`. A dream is an asynchronous job that reorganizes a memory store using past sessions.

```
POST /v1/dreams/{dream_id}/archive
```